When a shell crashes or is killed during a Code session in Claude Desktop, its tab remains open and offers Restart instead of vanishing along with its output. Closing a tab with a command still in progress brings a confirmation first, and the tab indicates that the command is running. These behaviors belong to the terminal tabs as updated in v1.49585.0 on 2026-09-08.